Owen copied a file-editing handler from a colleague's project into his own script for cleaning up lab data files. His script runs a Claude model released before Claude 4, and the copied check for `"str_replace_based_edit_tool"` never matches the requests that come in.

The mismatch comes from the version of Claude's Text Editor Tool, the built-in tool through which Claude asks to view, edit or create files. The copied handler was written for `text_editor_20250728`, which serves Claude 4 and later models. Owen's earlier model needs `text_editor_20250124`, and with that version the tool name is `str_replace_editor`. In Python, his check becomes:

```python
if tool_name == "str_replace_editor":
    command = tool_input.get("command", "")
```

The older version also has one more command. Besides `view`, `str_replace`, `create` and `insert`, an `undo_edit` command exists, so Owen adds a branch for it.